# Worked example: changing inherited code with Claude Code

A developer inherits a service and works through three requests with Claude Code, Anthropic's coding agent.

**First request: locate a behavior.** She needs to add an email rule, but neither filenames nor a simple text search reveal where validation lives. She types:

```
> where do we validate email addresses in this codebase? I want to add a new rule
```

Claude Code searches the repository, opens candidate files, and replies with file paths and line numbers, plus enough surrounding context to pick out the right match. When validation appears in several places, it indicates which location is the source of truth.

**Second request: understand a subsystem before touching it.**

```
> walk me through how the payment retry logic works
```

After finding and reading the relevant files, Claude Code describes the control flow in plain language: the entry points, the decision branches, the edge cases, and how the code connects to the rest of the system. She drills deeper with follow-ups in the form "where does X get set."

**Third request: a change across many files.** Because she wants to see the full scope before anything is edited, she uses plan mode. She presses Shift+Tab until the mode indicator shows "plan," then enters:

```
> refactor the auth module to use the new session store instead of SessionCache
```

The response is a numbered plan that names every file Claude Code will modify and the change in each one. She could approve it as written, but she amends it with "don't touch the logout route." Her files stay unedited until she gives approval.